Five link entries go into a Zoom Video SDK bot on Linux: `videosdk`, the GLib libraries, `pthread`, `z` and `lzma`. GLib (glib-2.0) is found with PkgConfig, the code compiles as C++14, and CMake must be at least version 3.10. All of this is set out in the CMakeLists.txt template of the video-sdk/linux skill, part of the partner-built Zoom plugin in anthropics/knowledge-work-plugins.

```cmake
cmake_minimum_required(VERSION 3.10)
project(ZoomVideoSDKBot)

set(CMAKE_CXX_STANDARD 14)

find_package(PkgConfig REQUIRED)
pkg_check_modules(GLIB REQUIRED glib-2.0)

include_directories(
    ${CMAKE_SOURCE_DIR}/src/include
    ${GLIB_INCLUDE_DIRS}
)

link_directories(${CMAKE_SOURCE_DIR}/src/lib/zoom_video_sdk)

add_executable(${PROJECT_NAME}
    src/main.cpp
    src/ZoomVideoSDKRawDataPipeDelegate.cpp
    src/ZoomVideoSDKVirtualAudioMic.cpp
    src/ZoomVideoSDKVirtualAudioSpeaker.cpp
)

target_link_libraries(${PROJECT_NAME}
    videosdk
    ${GLIB_LIBRARIES}
    pthread
    z
    lzma
)
```